Adding an encryption key for the first time takes two steps when self-hosted Claude Managed Agents is upgraded from 0.14.0 or earlier. First supply the key, which later releases require before the server starts. Then, after the upgrade, run `cma-server reseal`, since stored credentials stay unusable until that command has run. The key is provided through the database setting `CMA_STORE__CREDENTIALS_ENCRYPTION_KEY`.